**One header, repeated for the whole conversation**

A chat backend often builds its opening request in one function and its follow-up requests in another. If that backend asks the Claude Messages API to hold the conversation on the server through the `thread` field, both functions must attach the same beta value, because the requirement covers all of the thread's requests and the first one does not opt in the rest. The feature is message threads (beta), and the value to send each time is:

```
anthropic-beta: message-threads-2026-08-12
```